**Before applying a Terraform plan under a new Claude organization**

Pointing an existing Anthropic Terraform configuration at a different organization puts the resources that it already manages at risk. If the resulting plan would create one of them a second time and you apply it, Terraform no longer manages the original. The provider sometimes blocks the run first, and in that case the error reads `Resource belongs to another organization`. Getting a plan without that error doesn't mean the switch is safe.